**Q: We want Claude Code in our CI pipelines, and we have repos on both GitHub and GitLab. Does our model provider limit either one?**

It can limit the GitHub side. Claude Code GitLab CI/CD works on every provider, so your GitLab repos are covered however you authenticate.

Claude Code GitHub Actions works with five providers: a Claude subscription, the Anthropic Console, Amazon Bedrock, Google Cloud (Google managed), and Microsoft Foundry. It doesn't work with Claude Platform on AWS (`CLAUDE_CODE_USE_ANTHROPIC_AWS`) or Google Cloud (Anthropic managed) (`CLAUDE_CODE_USE_ANTHROPIC_GOOGLE_CLOUD`).

AWS and Google Cloud each have one offering that supports GitHub Actions and one that doesn't, so identify your exact offering first. If you're on either unsupported provider, GitLab CI/CD remains available to you.